**Q: Is Auto mode in Claude Code just all the safety checks switched off?**

No. Auto mode is a permission mode in which Claude works without routine permission prompts, but a classifier, an automated checker, reviews most actions in the background. It is targeted at blocking actions that are irreversible, destructive, or aimed outside your environment. When it blocks something, Claude usually either finds a safer approach or asks you for the go-ahead. The coverage has limits: the classifier checks most actions, which is not the same as every action. Caution still applies when skipping permissions, because a mistake can be harder to catch before it happens when Claude Code runs commands freely.